GitHub integration in Claude Managed Agents keeps two credentials apart. The one for the GitHub MCP server lives in a vault, which stores MCP credentials, and a session gets it by listing the vault's ID. The one for a mounted repository travels with that repository's resource entry. In the Go SDK's `Beta` types, the vault is attached through this field of `anthropic.BetaSessionNewParams`:

```go
VaultIDs: []string{vault.ID},
```

The repository's token is this field of `anthropic.BetaManagedAgentsGitHubRepositoryResourceParams`:

```go
AuthorizationToken: "ghp_your_github_token",
```